# How Claude Code Desktop saves simulator memory

To save memory, Claude Code Desktop can boot an iPhone or iPad simulator with some unused features switched off. What it switches off are iOS services, with iCloud and push notifications as examples. An installed app that needs one usually gets it without any action, since most come on automatically, but a service may remain off and need turning on by hand. The feature needs Claude Desktop v19.28495.0 or newer, and the iOS Simulator pane it belongs to is a macOS public beta.